Deciding which schema feature to use on Claude Platform starts with locating what needs a fixed shape. If it is the response that Claude writes, the answer is JSON outputs, requested through `output_config.format`. If bad tool inputs are breaking the application, the answer is strict tool use: `strict: true` guarantees that tool names and inputs are validated against a schema. Together, these two features go by the name structured outputs.